**We route traffic across several Claude models. Is a prompt cache hit the same percentage off everywhere?**

No single percentage applies. A cache read is billed as a share of the model's base input price, and the share depends on the model:

- **2.5%:** Claude Fable 5.2, Claude Mythos 5.2, Claude Fable 5.1 and Claude Mythos 5.1
- **5%:** Claude Opus 5.6, Claude Opus 5.5, Claude Sonnet 5.6 and Claude Sonnet 5.5
- **10%:** other models

Applied to base input prices, that gives $0.25 per million tokens on Claude Mythos 5.1 (2.5% of $10), $0.20 on Claude Fable 5.2 (2.5% of $8), $0.20 on Claude Opus 5.6 (5% of $4) and $0.10 on Claude Sonnet 5.6 (5% of $2).